The `is-this-a-problem` skill in the product-legal plugin of anthropics/claude-for-legal starts from the view that most "quick legal question" Slack messages are one of three things. Some are not a problem, and the skill says so fast. Some are a real issue needing a real look, and the skill routes them. Others look fine but hide a trap, which the skill aims to catch. Speed is the stated goal, since the product manager who asked wants an answer, not a memo.